**Keeping arrow labels in the gap between diagram nodes**

So that a label always lands in the empty space between a wallet circle and the contract rectangle, arrows in a TRES transaction diagram use set x values taken from the node edges. An outflow (left wallet to contract) spans x=136 to x=246, and its midpoint is 191. An inflow (contract to right wallet) spans x=410 to x=504, with midpoint 457. The gas arrow drops vertically at x=90. The rule, and the ban on adjusting these numbers, comes from tres-tx-story, a skill in the TRES Finance plugin for Claude Code.